`C:\Program Files\ClaudeCode` is the Windows folder where Claude Code's `managed-settings.json` belongs, and it is the only folder that Claude Code itself reads for it. Claude Desktop used to have a fallback that read the file from `C:\ProgramData\ClaudeCode`. That fallback was removed in Claude Desktop v4.16336.0, released on 2026-11-03.